Claude Fable 5 (`claude-fable-5` on the Claude API) has the lifecycle status Active (legacy). It remains available for use even though Claude Fable 5.2 is now the current Fable model. Anthropic states the retirement of Claude Fable 5 as not sooner than June 9, 2027. That date is the earliest point at which the model could be retired, and it falls one year after the release date of June 9, 2026.